`.asyncTools(...)` is the `SessionCreateParams` builder method that enables async tools on a Claude Managed Agents (beta) session in the Java SDK. Its argument is `BetaManagedAgentsSessionAsyncToolsEnabledParams.builder().build()`, a builder completed with no fields set. That class is imported from `com.anthropic.models.beta.sessions`. The call sits beside the agent reference, the environment ID and the title, with `agent` and `environment` created earlier.

```java
var session = client.beta().sessions().create(SessionCreateParams.builder()
    .agent(agent.id())
    .environmentId(environment.id())
    .asyncTools(BetaManagedAgentsSessionAsyncToolsEnabledParams.builder().build())
    .title("Quickstart session")
    .build());
```